**Retype instead of pasting again**

Pasting a credential a second time from the same document or chat is the step to avoid when Claude Code has blocked it for a character that HTTP headers can't carry. Type the characters near the reported position by hand as you re-set the named variable or setting, such as `ANTHROPIC_AUTH_TOKEN`. Running `/status` shows the credential source in use. These steps are the fix for the invalid request header value error.